The ICE score is presented in the roadmap-update skill of Anthropic's Product Management plugin as simpler than RICE (Reach, Impact, Confidence, Effort). Each item is scored 1-10 on three dimensions: Impact, how much it will move the target metric; Confidence, how sure the team is of the impact estimate; and Ease, the inverse of effort, so that higher means easier. The formula is ICE Score = Impact x Confidence x Ease. The skill recommends ICE for quick prioritization of a feature backlog, for early-stage products, or when data is insufficient for RICE.